**Welcome note to a new engineer: how our three workloads handle refusals**

Hi Tomás,

Before you touch the request code, here is why our Claude workloads treat refusals differently.

Our live product-description tool calls `claude-sonnet-5-5` on the Claude API and uses server-side fallback. That beta feature is configured through the `fallbacks` field, with the `server-side-fallback-2026-07-01` beta on the request. The API retries a refused request on another model by itself, and we receive one response. Only a refusal from a safety classifier triggers it, so rate limit and overload errors still need our ordinary retry logic.

The overnight catalog job is a batch, and batch requests don't support `fallbacks`. Please treat this as a hard rule. If even one request in a batch carries the field, the API rejects the entire batch with a 400 `invalid_request_error`, including all the requests that never set it. The field stays out, and any batch request that comes back refused gets retried afterward.

Our third deployment runs on Microsoft Foundry, which doesn't offer server-side fallback. Sending `fallbacks` there also produces a 400 `invalid_request_error`:

```text
The `fallbacks` parameter is not supported for Azure AI Foundry requests.
```

You won't find an "Azure AI Foundry" deployment in our inventory. The message simply uses another name for Microsoft Foundry, so it is talking about that third deployment. The options on Foundry are client-side fallback or a retry that we write ourselves.

When you copy request settings from the live tool to either of the other workloads, delete `fallbacks` first.

Glad to have you here,
Priya